Self-hosted Claude Managed Agents isn't switched on for everyone; you ask for it through your Anthropic account team. It is the form of Claude Managed Agents that runs on your own server. A new request may be unnecessary, because a Claude Console organization that you belong to could have access already. In that case, sign in to the Claude Console at https://platform.claude.com and switch to that organization.